If your identity provider signs its JWTs with HMAC (`HS256`, `HS384` or `HS512`), Anthropic will not exchange them for access tokens, and the algorithm `none` is refused as well. The provider has to use an asymmetric RSA or ECDSA family algorithm, chosen from ES256, ES384, ES512, RS256, RS384, RS512, PS256, PS384 or PS512. That list is the signing algorithm constraint applied during JWT verification in Claude Platform's Workload Identity Federation.